**Dropping from the 1-hour to the 5-minute cache halfway through a conversation: do I lose what's cached?**

You keep it. Anthropic measured this direction on the Claude Messages API on October 21, 2026, with Claude Fable 5.1, Claude Opus 5.5, Claude Sonnet 5.5 and Claude Haiku 5.5, using no tools, adaptive thinking and `high` effort. In a conversation cached at 1 hour, a 5-minute request read everything already in the prompt cache and wrote only its new turn, in 12 of 12 trials. The opposite change behaves differently: in a conversation cached at 5 minutes, the first 1-hour request that added a turn wrote the whole prompt at the 1-hour price.